**Q: A longtime client of mine holds a concentrated stock with a huge unrealized gain. I've heard the Claude for Financial Advisors rebalance review will mention the lost step-up if it drafts a sale, but won't guess at her health or how long she'll hold. Is that accurate?**

Yes. When the draft plan sells from a concentrated position with a large embedded gain, the `portfolio-rebalance-review` skill has Claude add a note beside that row. The note says that the sale realizes the gain and forfeits any step-up in basis at death, and it is there for the advisor to weigh against the client's circumstances. Claude is told never to estimate the client's holding horizon or health, and never to let either one decide whether a row is drafted.